**Thinking blocks and the prefix check on Claude Fable 5.1**

A multi-turn application on the Claude API resends the conversation with each request. With Claude Fable 5.1, that history should only grow at the end. Each assistant turn is added in the exact form the API returned, including its thinking blocks (the content blocks that carry the model's thinking), and turns already sent are left alone from one request to the next. This practice is called keeping the history append-only.

The reason is the prefix check. A thinking block's prefix is everything ahead of it: the system prompt, the tool list, and all earlier messages. The API accepts the block only as long as that whole prefix is unchanged.

Three common habits alter the prefix and therefore fail the check:

- adding a reminder for one turn and removing it later
- replacing older turns with a summary in place
- changing the system prompt partway through a session

Each has a second cost, because the prompt cache is also invalidated from the point of the change onward.

A failed check does not always announce itself. The request might come back as a 400 error, or it might not, so application code has to allow for both outcomes. A developer can pick the outcome with `thinking.block_binding.prefix_mismatch_behavior`, a beta setting that needs the `thinking-binding-controls-2026-08-01` header:

| Value | What the API does when a block fails the prefix check |
|---|---|
| `"error"` | Rejects the request with a 400 error |
| `"drop_block"` | Drops the invalid blocks |